Kofi sells handmade candles online, and his social ads just had their best month. He is tempted to double the budget tomorrow and asks whether a growth report would ever advise waiting.

It can. The output template of the growth-pulse skill in Anthropic's Small Business plugin treats a deliberate "don't do anything yet" as a real recommendation. In its made-up worked example, paid social, meaning paid advertising on social platforms, has cut cost per lead to USD 18 from USD 31. The third action reads: "Hold paid-social spend where it is." The reasoning is that the channel is performing but should not be scaled yet, because one more month of data will show whether USD 18 per lead holds at higher volume. A recommendation to hold counts as one of the report's actions.